Amara is wiring a full-page meeting into an alumni association site and has a list of setup calls, but no idea of their order.

The Client View quick start in the Zoom plugin's zoom-meeting-sdk-web skill gives five steps for the Zoom Meeting SDK for Web: check browser compatibility, preload WebAssembly for faster initialization, load language files, initialize, then join. Language loading must complete before init, so `ZoomMtg.init()` sits inside `ZoomMtg.i18n.onLoad()`, and `ZoomMtg.join()` goes in init's success callback.

```javascript
ZoomMtg.checkSystemRequirements();      // 1
ZoomMtg.preLoadWasm();                  // 2
ZoomMtg.prepareWebSDK();
ZoomMtg.i18n.load('en-US');             // 3
ZoomMtg.i18n.onLoad(() => {
  ZoomMtg.init({                        // 4
    leaveUrl: 'https://yoursite.com/meeting-ended',
    success: () => {
      ZoomMtg.join({                    // 5
        signature: signature,
        meetingNumber: '1234567890',
        userName: 'User Name',
        passWord: 'meeting-password',
      });
    },
  });
});
```

Client View is the full-page option and uses callbacks, hence the nesting.